The move from zero data retention (ZDR) to Enterprise Frontier Safeguards (EFS) on Claude Platform applies to a customer whom a platform marked as eligible while it had only the ZDR terms. It has six steps:

1. Finish the organization's setup, including the EFS terms.
2. Get the Anthropic account team's confirmation that this customer can be marked for EFS.
3. Move the customer's ZDR requests to 30-day retention, or pause them.
4. Remove the mark.
5. Mark the customer again.
6. Check the customer's status.